**Q: I run a self-hosted sandbox with the Anthropic Python SDK. How can I see in my traces how long each job took?**

Look at the `anthropic.environment.work` OpenTelemetry span. In a self-hosted sandbox, the jobs are called work items, and two SDK helpers claim them: the environment worker and the work poller. These helpers emit exactly one `anthropic.environment.work` span per work item. The span starts when a poll returns the work item and ends when the handling of that item ends, so its duration is the handling time. The period before the poll returns the item falls outside the span. The same span is available from the `ant` CLI and from the TypeScript and Go SDKs.